**Which Claude Code gateway guide fits which role**

*Our company already runs an LLM gateway. Can Claude Code use it instead of the Claude apps gateway?*

Yes. The Claude apps gateway, Anthropic's self-hosted gateway, is one choice, and an existing or third-party gateway product that your organization operates is another. The gateway overview explains what a gateway is and how to choose between the two. A separate guide on other LLM gateways covers rolling out a gateway your organization runs and how it interacts with claude.ai subscriptions.

*I am the admin handling the rollout. Where do I start?*

Use the admin checklist, "Roll out an LLM gateway for your organization." That checklist draws on the Claude Code gateway compatibility guide as its technical reference. The compatibility guide is written for operators configuring a gateway product. It describes the endpoints Claude Code calls, the headers and body fields the gateway must forward, and the features that stop working when those are stripped.

*I am a developer who was handed a gateway credential. Is the compatibility guide for me?*

Your guide is "Connect Claude Code to an LLM gateway," which holds per-developer configuration and a troubleshooting table.

*We chose the Claude apps gateway. Where are its endpoints described?*

That gateway publishes its own reference at `GET /protocol`. The reference covers sign-in, inference, managed settings, model discovery, and telemetry endpoints for that gateway.

*Does our own gateway need token-counting endpoints?*

No. They are optional, and when a gateway omits them, Claude Code estimates context usage from character counts.